Anthropic's Enterprise AI Transformation Guide warns companies to resist the urge to extend AI pilots indefinitely. It says that most successful pilots run 8-12 weeks, and it treats week 12 as the point for rethinking one that has not delivered. In the guide's words, "if you're not seeing results by week 12, you likely need to adjust your approach or use case, not your timeline."